A general counsel at an advertising agency has a suspicion: the written standard for one clause says one thing, yet her lawyers keep agreeing to something else. She would like to be told when exceptions have piled up enough to question the standard itself.

That is the job of playbook-monitor, an agent in the Commercial Legal plugin for Claude. It watches the deviation log, the record of departures from the team's playbook of contract positions. When a clause position has been deviated from enough times to suggest the playbook is out of step with practice, the agent proposes playbook updates.

The marketplace listing calls it data-triggered, in contrast to the plugin's deal-debrief and renewal-watcher agents, which run weekly by default. Its output is a proposal to update the playbook, which the general counsel can then consider.